**Output that shows up after a call has ended**

A background job can still emit a stray line after the application has told Claude the job's outcome. That extra output gets dropped, and no new `tool_result` block goes out for the call's `tool_use_id`. In the async tools feature of the Claude API, a call accepts more results only while it is running, and the block that ends it, the final result, is the last thing sent for it.